Keeping prompt caching switched on in both arms of a Claude API latency test is required whenever the thing under test only trims the upload. Trimming what the client sends does not shrink what the model reads, since the full conversation is still read on each call, and it stores nothing in a cache. This describes a message thread, which is an addition to caching and never a substitute for it, so threaded and unthreaded runs differ only in the thread.